Reviewing a rebuilt memory store is a memory store call, so it goes out with `agent-memory-2026-07-22`. Starting a session that attaches the store uses `managed-agents-2026-04-01` instead. Creating or polling the job that produced the store needs a third value, `dreaming-2026-04-21`. This split of beta headers by call type is how a workflow built on dreams operates, dreams being the research preview memory-curation jobs in Claude Managed Agents.